**How writes affect `auto_raise`**

The `auto_raise` field on a Claude API `spend_limit` tracks an automatic raise on a Claude Enterprise member's per-user limit, which Anthropic reverts some time after `expires_at`. Setting the limit to a different amount before the revert, through the API or in claude.ai, ends the raise for good. The field becomes `null` and the limit is not reverted, even if a later write sets the raised amount again. Setting the same amount leaves the raise in place, and the revert still happens. A later period's automatic approval can start a new raise on the same limit.